**Does my eval runner need its own display code for the plots and files Claude writes? Using the claude-api skill.**

No. The runner's only job for artifacts is to fill the attachment slot. The skill's full viewer, built by `build-report.mjs`, has prebuilt rendering for what cases consume or produce: input PDFs and images, computer-use screenshots, generated HTML, SVG and plots, and files the model wrote.

What you see depends on which builder ran, though. The lite report, from `build-report-lite.mjs`, renders none of these artifacts. It links each trace file, and you open the paths referenced there yourself. Since the full builder is usually absent, expect that manual step, and keep each attachment's `ref` path relative to the flow root (`.claude/hillclimb/<flow>/`) for either report.